**Picking more than one option in a dropdown cell**

A campaign tracker might call for a cell where the user picks several options from the same dropdown list. The spreadsheet built into Claude can't do that yet. It can insert dropdowns, checkboxes, and dates from the right-click "Insert" menu, but a dropdown that accepts multiple selections isn't among them. The missing feature is the multi-select dropdown, and the product is Claude Sheets, currently a beta for Pro, Max, Ultra, Team, and Enterprise plans.